A podcast-editing assistant on the Claude API rebuilds its request every turn: it rewrites the instructions to name the current segment and trims old messages. Costs are high, and some requests now fail outright.

Both symptoms can share one cause. Prompt caching reprices an unchanged request prefix to the model's cache-read rate, and editing `system`, `tools` or earlier messages restarts that cache. On models that run the preserved-thinking check, each thinking block (the model's earlier reasoning) is also tied to the conversation that produced it, and those same edits invalidate it. Where the check is enforced, the request is rejected by default.

One rule fixes both problems: keep `system` and `tools` fixed for the whole session, and treat `messages` as append-only. The current segment name then goes into a new message at the end of the conversation.